**One server, two entries: declaring a route on Docker Compose**

Say a search MCP server listens at `http://10.0.12.7:9000` and should be reachable through a Claude Enterprise MCP tunnel deployed with Docker Compose. It has to be declared twice. The tunnel client learns only the name, from the `servers` list in `config/tunnel-client.yaml`:

```yaml
servers:
  - name: search
```

The proxy gets the name along with the address, from `routes` in `config/mcp-proxy.yaml`:

```yaml
routes:
  search: http://10.0.12.7:9000
```

If the tunnel already exists and you're deploying a further install of it, keep the routes identical to those of the existing install.